**We set a monthly spend limit on Claude Platform on AWS and usage still went past it. Is that a bug? Do we pay for the extra?**

That is expected behavior, and the overshoot is billed. Claude Platform on AWS calculates spend at list prices, and the figure can take about 2 hours to reflect recent usage. During that lag, requests can keep succeeding after your real usage has passed the threshold.

The delay affects limits you set yourself and also the monthly spend cap attached to your usage tier. If you must stay under a particular amount, set your limit low enough to leave room for roughly 2 hours of traffic.